`event_data` is an optional object on the `platform_federated_authentication` activity in the Claude Compliance API feed, the activity that logs attempts to exchange an OIDC token for Anthropic API credentials or to authenticate as an OAuth app. Among its fields are three IDs. `federation_rule_id` ("fdrl_...") is the federation rule that matched the request. `issuer_id` ("fdis_...") is the registered identity issuer for the request. `requested_service_account_id` ("svac_...") is the service account the caller requested to authenticate as. Each of them is optional and may be null.